Each month Beatriz, an IT administrator at a company on Claude Enterprise, assembles a spreadsheet by hand: who used Claude, what it cost, which spending caps apply and who holds which role. Her team writes its automation in Go.

The Admin API covers this work. Version 1.77.0 (2026-09-30) of the Anthropic Go SDK made the Organization API endpoints generally available and added these to the Admin API:

- Claude Enterprise analytics
- per-user usage and cost reports
- spend limits
- RBAC (role-based access control) groups and roles
- Plugins and Plugin Marketplaces

That release also allowed removing a plugin's org-wide installation setting. Version 1.78.0, released the same day, added the list spend limits endpoint. Beatriz wants to list the caps as well as pull per-user reports, so 1.78.0 or later is the version for her automation.